A product owner can reach the point where reviewing a finished spec is their first touch on it. In that end state, merging an accepted `intent.md` proto-spec fires a non-interactive job, which loads the organization's skills, generates the requirements and design spec, and opens `spec.md` as a pull request. Teams get there gradually: manual runs of the prompt come first, followed by packaging it as a slash command for the whole organization. This progression is the advice in the Design stage of Anthropic's AI-native SDLC playbook.